**Moving EFS storage scripts from cURL to Ruby. What does the SDK add for me?**

Most of it, with one gap. For customer-owned storage in Enterprise Frontier Safeguards (EFS, in beta), the Anthropic SDK for Ruby attaches your credential and the `anthropic-version` header without being asked. Calls on External Storage, which is Anthropic's record of your bucket, also get `anthropic-beta: efs-2026-10-01` automatically.

The gap is workspace requests that set `inference_data_privacy`, such as attaching storage to a workspace or detaching it. The SDK leaves the beta header off those, so you hand it `efs-2026-10-01` yourself. The other Anthropic SDKs, including Java, PHP and Rust, split the work the same way.